A tutoring startup shows parents a clean conversation log, and its developer, Lucía, strips out status changes and other noise after each download. The tutor runs as a Managed Agents session on Amazon Bedrock.

The `types[]` query parameter of the beta List Events endpoint does this filtering. Its values match the `type` field on returned events, for example `user.message` or `agent.tool_use`. Omitting it returns all event types.

```http
GET /anthropic/v1/sessions/{session_id}/events?types[]=user.message&types[]=agent.message
```

One exception applies to two types. If the service does not support MCP elicitation, a request that names `agent.mcp_elicitation` or `user.mcp_elicitation_response` fails with a 400 error. Should Lucía add those types and receive that error, the remedy is to send the request again without them.